A QA automation product lets Claude begin by reading test plans, then hands it control of a browser or desktop once a test machine is ready. The developer already sends full definitions of custom tools in the middle of a conversation and plans to introduce the screen-control tools the same way.

That route is closed for two tools. Under the Claude API beta `inline-tools-2026-09-15` for mid-conversation tool changes, a `tool_addition` block can normally carry a whole definition as a `tool_definition`. During this beta, the computer use and browser use tools can't be defined like that.

Declare them in `tools` from the first request instead, and add them by reference when the machine is ready. The system message then holds a `tool_addition` whose `tool` has `"type": "tool_reference"` and the declared tool's `name`. A referenced tool that starts hidden is declared with `"defer_loading": True` in Python.